**When delegation in Claude Code pays for itself**

Context isolation, parallel execution, and a fresh perspective are the three gains that Anthropic says can justify handing work to a separate Claude instance in Claude Code. If none of them helps with the task, the costs remain: a new context has to be started, tokens are spent, and the developer sits one step further from the work. Those costs apply to every subagent that gets spawned.